`https://api.anthropic.com/v1/environments` is the endpoint where the Managed Agents quick start for the shopping agent in Anthropic's commerce-agents repository creates its environment. The config has type `cloud` and limited networking that allows MCP servers and lists the business's host. Requests carry an API key header, a version header and the beta header:

```bash
H=(-H "content-type: application/json" -H "x-api-key: $ANTHROPIC_API_KEY"
   -H "anthropic-version: 2023-06-01" -H "anthropic-beta: managed-agents-2026-04-01")
curl -sS https://api.anthropic.com/v1/environments "${H[@]}" -d '{"name": "commerce",
  "config": {"type": "cloud", "networking": {"type": "limited", "allow_mcp_servers": true,
             "allowed_hosts": ["<YOUR_HOST>"]}}}'
```